**Local session list: no user or organization filter**

The local session list in the Claude Compliance API offers neither a user filter nor an organization filter. In this it differs from the remote session list, which accepts `user_ids[]` and `organization_ids[]`. To determine whose local session is whose, read `user.id` on each session object that the list returns.